The Fundraise Up for Donors plugin, which connects an AI assistant to nonprofits on the Fundraise Up platform, provides seven tools. Its Claude marketplace listing names them as follows:

```
confirm_donation_session
create_donation_session
get_campaigns
get_donation_session_status
get_organizations
search_campaigns_by_intent
update_donation_session
```

Four of the names refer to a donation session, two refer to campaigns, and one refers to organizations.